**Q: Building a little debug panel that shows `statusText` and a few headers for each Claude API call. The message object has none of that. Where does it live?**

It lives on the raw `Response` from `fetch()`, which the Anthropic TypeScript SDK (`@anthropic-ai/sdk`) can hand to you. Most SDK methods return a promise type called `APIPromise`, and you can chain `.asResponse()` or `.withResponse()` onto it. Either one exposes the raw `Response`.

```typescript
const response = await client.messages
  .create({
    max_tokens: 1024,
    messages: [{ role: "user", content: "Hello, Claude" }],
    model: "claude-opus-5-6"
  })
  .asResponse();
console.log(response.statusText);
console.log(response.headers.get("X-My-Header"));
```

Your panel needs a separate path for failures. When the API answers with an error status, both methods throw an `APIError` instead of returning the `Response`.